Late on a Friday, a sourcing lead at a plastics plant looks over her supplier emails, types "Send them out" and reaches for her coat. Will the messages be in suppliers' inboxes by the time she reaches the car park?

They will not. The `approval-gates.md` file of the Claude for Manufacturing plugin tells the `supplier-quote-request` skill to answer "Send them out" with the drafts and one sentence saying nothing was sent. No send tool is called, and M365 is read-only. The reason is the plugin's send gate, under which every supplier email is a draft the buyer sends from her own mailbox.

So she sends them herself and then says so. Until she does, no email is reported as sent. Once she confirms, the sending is recorded with her date and her words.